**Q: I'd like changes to our Claude Managed Agents configuration to be tracked in version control like everything else. Is that a supported way of working, or do I have to script it with the SDK?**

It's the recommended way. Define your agents and environments as version-controlled files and sync them with the `ant apply` CLI command. That divides the work in two. The CLI owns the control plane, which means creating and updating agents and environments. Your application owns the data plane, which means starting sessions with the agent ID you stored, such as through `client.beta.sessions.create` in Python.

SDK calls like `client.beta.agents.create` and `client.beta.environments.create` remain available for cases where you must provision programmatically. Even then, production code should make the create call during setup and keep it out of the request path.